A platform engineer named Tomasz keeps hearing that Claude Code "sometimes refuses to do things". He can't tell whether his hooks are deliberately stopping actions, crashing quietly or being cut off early.

The `claude_code.hook` span in Claude Code's OpenTelemetry traces (beta) separates these outcomes into four counters:

- `num_success`: hooks that completed successfully
- `num_blocking`: hooks that returned a blocking decision
- `num_non_blocking_error`: hooks that failed without blocking
- `num_cancelled`: hooks cancelled before completion

To see which configuration produced those numbers, Tomasz also sets `OTEL_LOG_TOOL_DETAILS`. Only then does the span carry `hook_definitions`, the hook configuration serialized as JSON.

The span exists only while detailed beta tracing is on, through `ENABLE_BETA_TRACING_DETAILED=1` together with `BETA_TRACING_ENDPOINT`. Interactive CLI sessions additionally require an allowlisted organization. This mode is meant for debugging and should stay off in production.